A team that wants to automate adding and attaching an AWS KMS key on Claude Platform on AWS can skip the clicking and write a script. The endpoints for that are listed in the IAM actions documentation. Anyone doing this part of CMEK (customer-managed encryption keys) setup by hand takes the other path, which begins with a sign-in through AWS and continues in the Claude Console.